Someone building a skill for a Claude Code plugin first learns how it will be used through concrete examples, then plans its reusable contents, then creates its directory structure, and then edits it. Those are the four opening steps of an ordered procedure in which skipping is allowed only with a clear reason that a step is not applicable. The procedure is called the "Skill Creation Process", and it comes from the skill-development skill that ships in the plugin-dev plugin of anthropics/claude-plugins-official on GitHub.